**How do I turn thinking off on Claude Sonnet 5.6? Using PHP.**

You can't. Thinking, the reasoning that the model does ahead of its answer, is always on for Claude Sonnet 5.6, Claude Opus 5.6 and Claude Opus 5.5. Sending `thinking: ['type' => 'disabled']` through the Anthropic PHP SDK returns a 400 from the Claude API at every effort level, so lowering effort doesn't unlock it. A thinking budget (`budgetTokens`) gets a 400 as well. Two forms are equivalent on these three models: leave `thinking:` out, or send `['type' => 'adaptive']`. To change how deeply they think, use the effort setting in `outputConfig:`.